**A test that compares byte counts keeps failing**

For a transit signage system, Claude renders route maps as PNG files with the code execution tool. The integration test has Claude print each map's size and hash inside the sandbox container, downloads the map through the Files API, and asserts that the values match. They never do, although the two images look identical.

The assertion is the problem. On the Claude API, supported media such as PNG is signed with C2PA Content Credentials, a manifest embedded in the file's metadata. That manifest adds a few kilobytes, so the downloaded file has a different size and checksum from the copy in the container. The visible content is unchanged.

The test should stop treating in-container values as a reference. If the signage players need a hash to validate their cached maps, compute it from the downloaded file.